Most requests from a résumé-formatting service on Claude Opus 5 succeed, but those from the premium tier return a 400 error. Every tier turns reasoning off; premium alone runs at `max` effort.

That combination is the cause. In the Claude Messages API, `thinking` type `"disabled"` means no thinking and takes no other fields. Claude Opus 5 and Claude Haiku 5.5 think adaptively by default and allow `"disabled"` only when effort (how much work goes into the response) is `low`, `medium`, or `high`. At `xhigh` or `max` they reject it. This request works:

```json
{
  "thinking": {"type": "disabled"},
  "output_config": {"effort": "high"}
}
```

Claude Sonnet 5, also adaptive by default, accepts `"disabled"` without that effort limit. A token budget is no way around it: all three models return a 400 error for `"enabled"`.